**Capping the length of one wait**

An application that wants each pause for a running tool call to last no more than, say, ten minutes can tell the model so in the Claude beta Messages API. Stating the cap does not stop anything automatically: enforcement is absent on the API side, and the application's own code has to end the wait. The cap is given in seconds, with a minimum of 1 and a maximum of 86400, through the optional `max_wait_seconds` field of the `wait_20261101` tool.

```json
{"type": "wait_20261101", "name": "wait", "max_wait_seconds": 600}
```